**Tabletop drill: rehearsing a missing-phone response in Claude Enterprise**

This drill tests whether an IT team can end a member's Claude sessions with the Admin API's sign-out endpoint, which is in beta and leaves the person's membership in place. The facilitator reads each prompt and compares the team's reply with the expected one.

*Prompt 1: "Nothing has happened yet. What should already exist?"* An Enterprise Admin API key with the `write:members` and `read:members` scopes, created ahead of time for this endpoint.

*Prompt 2: "Jane reports her phone missing."* The team goes to the identity provider and signs Jane out or disables her account there. Starting in Claude fails the drill, because the phone's identity provider session or Jane's mailbox lets its holder sign in to Claude again.

*Prompt 3: "Find her."* The Python SDK lookup is:

```python
import anthropic

client = anthropic.Anthropic()
users = client.organization.users.list(email="jane@example.com")
for user in users:
    print(f"{user.id}: {user.email} ({user.role})")
```

Someone must confirm that the result is Jane, since the match accepts variants of the same address.

*Prompt 4: "The sign-out returned 503."* The team sends `POST /v1/organizations/users/{user_id}/sign_out` again, with the `id` from the lookup, and keeps sending it until it gets a 200. That retry rule is for 503. A 400 with `cannot_sign_out_primary_owner` is a separate failure.

*Prompt 5: "The Activity Feed shows a sign-in after your first request."* The team repeats the request after 5 minutes, and warns Jane beforehand, because the repeat ends any session she has started since. The same repeat applies when the evidence is in the audit log export, or when Jane was signing in to an app such as Claude Code. If the request cannot be sent, the **Sign out everywhere** action is the substitute.